A general counsel at a furniture maker logs dozens of case developments a month and worries that, in a hurry, she will record a bad ruling without asking whether it changes how the company classifies the case. The `/matter-update` skill in Anthropic's litigation-legal plugin (GitHub repository anthropics/claude-for-legal) builds that question into the logging step. Four event types force a re-check of the matter's `materiality` field: substantive events (new facts, a key document, a merits ruling), strategy events (a posture shift, a settlement offer made or received), risk re-assessments (severity or likelihood changed), and regulatory or enforcement developments. For any of these, the skill tells Claude to "always prompt" and not to let the user move on without an explicit answer. Her ruling on the merits counts as substantive, so the materiality question comes up while she logs it.